**Q: My token script sometimes opens a browser for sign-in. How can it tell whether anyone is actually sitting in front of Claude Desktop on 3P?**

Check the `CLAUDE_HELPER_CONTEXT` environment variable. Claude Desktop on 3P sets it every time it runs a credential helper, the executable that prints the inference token, so the script can decide whether interactive authentication, such as opening a browser or prompting for a device code, is appropriate. It has five values:

- `interactive`: the user started a session and is present, so interactive sign-in is acceptable.
- `mid-session-refresh`: a running session's credential expired. Prefer a silent refresh, because the user is waiting on a turn.
- `scheduled-task`: a scheduled task started with no user present.
- `setup-test`: the in-app configuration window's connection test.
- `background`: a background probe or health check.